**`getFsReadConfig()` and `getFsWriteConfig()` in srt**

`getFsReadConfig()` and `getFsWriteConfig()` in Anthropic Sandbox Runtime (srt) carry literal-marked entries in four fields: `literalDenyOnly`, `literalAllowWithinDeny`, `literalAllowOnly` and `literalDenyWithinAllow`. Each may be absent when it has no entries. Embedders should hand these objects on whole instead of rebuilding them from `denyOnly` and `allowOnly`. An empty `denyOnly` no longer means that nothing is read-denied. The call below gives every path the command may write.

```ts
writeRootsOf(getFsWriteConfig())
```